**I never touched `modelDiscoveryEnabled` in Claude Desktop on 3P. I thought unset meant it always queries our gateway for models at launch?**

Unset does mean on, but with an exception. `modelDiscoveryEnabled` controls whether Claude Desktop fills the model picker from the provider at launch. When the key is unset and you connect through a gateway or the Claude API, including on AWS or Google Cloud, the app skips discovery if `inferenceModels` is set and contains no tier aliases. A tier alias is a short name such as `sonnet`, and those need discovery. So with a gateway, a list like this one, made only of full IDs, means no discovery runs:

```json
["claude-sonnet-5", "claude-opus-4-8"]
```